Nadia's runners already launch each session through a shell script, and she wants that script to hand sessions a file of tool servers. On an older build, those tools once disappeared in the middle of a session.

In Claude Code self-hosted environments (public beta on Team and Enterprise plans), such a script is a wrapper: the runner starts it in place of the Claude Code binary. It supplies MCP servers by appending `--mcp-config` after `"$@"`:

```bash
exec "$CLAUDE_RUNNER_CLAUDE_BIN" "$@" --mcp-config /etc/claude/mcp.json
```

A session's delivered servers can be updated mid-session. To keep the file's servers running through that, the wrapper must pass the full environment to the child, as `exec` does. Before Claude Code v2.1.299, the stdio, HTTP, and SSE servers in the file shut down at the first such update that didn't name them, which matches what Nadia saw.